Two people share coordination of every Model Context Protocol specification release cycle, one in the lead role and one in the second role. Whoever holds the second role on a given release moves up to lead the next one. SEP-3398, "Release Cycle Updates," accepted 2026-10-14, names these positions the primary release manager and the secondary release manager.